On Claude Platform, Enterprise Frontier Safeguards (EFS) access depends on whether an organization processes protected health information (PHI). Accepting the terms gives access only to organizations that process none. A Business Associate Agreement (BAA) with Anthropic makes no difference to this rule, so an organization with a BAA that processes PHI still doesn't get EFS by accepting the terms. The limit matters to any company planning to offer EFS to its customers, which is in beta.